Sometimes the agent at a pet-insurance startup follows the claims team's procedures, and sometimes it acts as if they don't exist. They are stored in `services/claims/.claude/skills`, inside a larger repository that each session mounts. In Claude Managed Agents (beta), skills are instruction folders with a `SKILL.md` file, and the session-start scan of a `github_repository` resource covers the repository's root `.claude/skills` directory.

A `.claude/skills` directory anywhere else, such as inside a package subdirectory, isn't announced at session start. Its skills can still surface when the agent reads files under that subtree, which fits the uneven results: work that touches `services/claims` may expose them. To have a procedure announced from the start, place it at `.claude/skills/<skill-name>/SKILL.md` in the repository root and begin a new session. Repository discovery runs in cloud sandboxes and needs the agent's `read` tool, which is on by default.